Changing the `model` value is the visible part of retrying a refused Claude API request yourself, but the other settings deserve a check too. They were chosen for the model that declined, and the retry is going somewhere else, such as to `claude-sonnet-5-5` after `claude-haiku-5-5`. The rule is that settings must fit the second model, since the retry goes through that model's usual request validation.